**Cloud environments: add, edit, archive**

Cloud environments in Claude Desktop's Code tab are managed from the environment selector, the control that sets where Claude runs. To add one, open the **New environment** dialog and select **Cloud** if the dialog asks where the environment runs. To edit or archive an environment of your own, hover over its entry and click the gear icon.